**Q: What HTTP call does the Zoom plugin's sample meeting service make to create a meeting?**

The `createMeetingCommand` example in the partner-built Zoom plugin (anthropics/knowledge-work-plugins) sends `POST https://api.zoom.us/v2/users/{hostUserId}/meetings`. It authenticates with a bearer token fetched from the central token broker and sends a JSON body with `topic`, `type: 2`, `start_time` and `duration`. The caller passes `hostUserId` in the input, which the example annotates as an "explicit user for S2S" (server-to-server).

```ts
const token = await deps.tokenBroker.getToken();
const res = await fetch(
  `https://api.zoom.us/v2/users/${encodeURIComponent(input.hostUserId)}/meetings`,
  {
    method: 'POST',
    headers: {
      Authorization: `Bearer ${token}`,
      'Content-Type': 'application/json',
    },
    body: JSON.stringify({
      topic: input.topic,
      type: 2,
      start_time: input.startTime,
      duration: input.duration,
    }),
  },
);
```